`client.Messages.Batches.ListAutoPaging()` shows how the `.ListAutoPaging()` methods of the Anthropic Go SDK are used. It returns an iterator over the items of every page of the list endpoint, and further pages are fetched as needed. `iter.Next()` drives the loop, `iter.Current()` returns the item, and `iter.Err()` is checked once the loop has ended.

```go
iter := client.Messages.Batches.ListAutoPaging(context.TODO(), anthropic.MessageBatchListParams{
	Limit: anthropic.Int(20),
})
for iter.Next() {
	messageBatch := iter.Current()
	fmt.Println(messageBatch.ID)
}
if err := iter.Err(); err != nil {
	panic(err.Error())
}
```